Sending `DELETE /v1/organizations/users/{user_id}` to the Admin API, with a key that has `write:members`, removes a member from a Claude Enterprise organization. Any purchased seat the person occupied returns to the organization's pool. The response is an object of type `user_deleted` containing the member's `id`. Holders of an administrative role (`owner`, `membership_admin` or `primary_owner`) can't be removed this way, and removals return 400 if the identity provider manages membership (SCIM). In the Anthropic Python SDK:

```python
import anthropic

client = anthropic.Anthropic()

removed_user = client.organization.users.remove("user_01AbCdEfGhIjKlMnOpQrSt")

print(f"id: {removed_user.id}")
```